**Q: I cut my Claude prompt way down, expecting my long report-generation job to finish much sooner. It barely moved. What did I get wrong?**

The result fits the kind of wait you are measuring. Trimming a prompt on the Claude API is a latency lever when the wait that matters is the first token, since each uncached input token adds to time to first token (TTFT). Your wait is the whole task, and in that case most of the time usually goes to writing output. A shorter prompt then mostly saves cost.

So decide which wait your users experience. If someone is watching for the reply to begin, input trimming is worth timing. For a job judged on when it finishes, output tokens are where the time usually sits, and reducing them is a separate lever to test on your eval.